The reconnect routine for a Claude Managed Agents session (open the stream, list the history with `events.list()`, dedupe on event ID) is meant to be run again whenever a stream stops early. "Early" means that the stream threw or ended before either of two events arrived: `session.status_terminated`, or `session.status_idle` with a `stop_reason.type` other than `requires_action`. A clean ending counts as much as a thrown error, because the server can end a quiet stream with no error, and a closed stream is no proof that the turn is over.